Thousands of short customer reviews arrive at a coffee-subscription service each week, and an engineer wants a Sonnet or Haiku model on AWS to tag each one by roast and complaint. On the `bedrock-mantle` endpoint of Claude in Amazon Bedrock, two candidates are open access, meaning open to all Amazon Bedrock customers: Claude Sonnet 5 (`anthropic.claude-sonnet-5`) and Claude Haiku 4.5 (`anthropic.claude-haiku-4-5`).

The same endpoint also serves Claude Sonnet 5.5 (`anthropic.claude-sonnet-5-5`) and Claude Haiku 5.5 (`anthropic.claude-haiku-5-5`). Those two are not listed as open. Their access criteria appear on the Amazon Bedrock model access page in the AWS console, which the engineer should read before planning the tagger around either 5.5 model.